**Claude Managed Agents production setup: the five pieces**

The Claude Cookbook tutorial "Managed Agents tutorial: production setup," published April 8, 2026, covered the machinery around the agent loop and named five pieces that a Managed Agents app needs before real users see it. They were MCP (Model Context Protocol) toolsets for talking to SaaS APIs, vaults for per-end-user credentials, webhooks for human-in-the-loop work, the resource lifecycle verbs (list, retrieve, update, archive, delete), and inference geography pinning with `inference_geo`. Its end-to-end flow touched the first four and closed with the geography pin.